# How to Review Open Reconciling Items Period Over Period

These steps follow the reconciliation skill in Anthropic's finance plugin, published in the knowledge-work-plugins repository on GitHub. Reconciling items are the differences identified when a general ledger balance is compared with a subledger, a bank statement or third-party data. The aim is to catch balances that are growing over time.

1. **List the items in the aging report.** The skill's template has eight columns:

```
| Item # | Description | Amount | Date Originated | Age (Days) | Category | Status | Owner |
|---|---|---|---|---|---|---|---|
| 1 | [Detail] | $X,XXX | [Date] | XX | [Type] | [Status] | [Name] |
```

2. **Compare the total with the prior period.** Raise a flag if total reconciling items exceed the materiality threshold.

3. **Count the items.** Raise a flag if the number is growing from one period to the next.

4. **Check amounts against escalation triggers.** In the skill's illustrative table, a supervisor reviews an individual item over $10,000, while the controller reviews an individual item over $50,000 or a total over $100,000. Real thresholds should come from the organization's materiality level and risk appetite.

5. **Look for repeats.** An item that appears every period may indicate a process issue. For recurring items, the skill's root cause analysis practice is to investigate that underlying issue and fix it.

6. **Track each open item to resolution.** The follow-through practice warns against simply carrying items forward indefinitely.

The skill does not provide financial advice, and qualified financial professionals should review the reconciliation before sign-off.